**The "try hard enough or know enough" heuristic for Claude Code**

Lydia Hallie's diagnostic question applies when Claude has been given clear context in Claude Code and still gets something wrong: "did it not try hard enough, or did it not know enough?" Not trying hard enough points to a higher effort level, the setting for how much work Claude does. Not knowing enough points to a larger model. In her July 7, 2026 article she offers this as a way to pick a starting point, not a hard rule, and says users should begin with the defaults and, most of the time, not think about either setting.